**Q: How should my error handling classify a Claude API response that got cut off for length? Right now it counts as a success with partial output.**

Reclassify it. A response ending in `stop_reason: max_tokens` hit the cap on a single response's length, and it should be treated as a failure.

Do not expect a retry to rescue it, though, because retrying capped attempts rarely helps. Run the attempt again at the same cap and most such attempts fail a second time. Run it again at a higher cap and you pay for the wasted first attempt on top of the new one. The better fix is upstream: give agentic work a `max_tokens` of 64,000 from the start, or 128,000 when a single cut-off attempt is costly.